**`client.messages.create` with a forced tool (Anthropic Python SDK)**

`client.messages.create` takes both `tools`, the full list of tool definitions, and `tool_choice`, which names the one Claude must call:

```python
from anthropic import Anthropic

client = Anthropic()

response = client.messages.create(
    model="claude-haiku-5-5",
    max_tokens=4096,
    tools=tools,
    tool_choice={"type": "tool", "name": "print_sentiment_scores"},
    messages=[{"role": "user", "content": query}],
)
```

In this call `tools` holds definitions for `print_sentiment_scores` and `calculator`, and `query` is the user's text. The model has to accept forced `tool_choice`. Claude Haiku 5.5 does, whereas Claude Opus 5.5, Claude Sonnet 5.5 and Claude Fable 5.1 answer with a 400.